# Review Checklist for Claude Code Slash Command Frontmatter

This checklist is for reviewing the YAML frontmatter, the optional metadata at the top of a Claude Code slash command file. It applies the best practices in the plugin-dev plugin's frontmatter reference to three fields.

## `description`

This optional string is what `/help` shows for the command. If it is missing, the first line of the prompt stands in.

- Is it under 60 characters? Roughly that length is the recommended maximum for `/help` display.
- Does it begin with a verb such as Review, Deploy or Generate?
- Is it specific? The reference rejects "Review" as too vague.
- Is it free of redundant words such as "command" or "slash command"? "This command reviews PRs" fails because "This command" is unnecessary.

A passing example from the reference is "Review PR for code quality and security".

## `allowed-tools`

This field controls which tools the command can use.

- Does it differ from the conversation's permissions? If it does not, it should not be specified.
- Is the list as restrictive as possible?
- Does Bash carry a command filter, `git:*` and not `*`?
- Is there documentation of why these specific tools are needed?

## `model`

This field selects the Claude model that runs the command.

- Is there a specific need for it? Without one, it should be omitted.
- Could `haiku` be used for speed?
- If the value is `opus`, is the task genuinely complex?
- Has the command been tested with different models to find the right balance?